**Proving possession of the verifier when redeeming a Zoom code**

An app that receives an authorization code from Zoom under PKCE (Proof Key for Code Exchange) must show that it holds the original secret, the `code_verifier`. It does so in its callback handler by taking `code` from the query string, loading the verifier it saved, and sending both in a form-encoded POST together with `grant_type=authorization_code` and `redirect_uri`. The Zoom plugin's PKCE guide, part of Anthropic's knowledge-work-plugins repository, sends that request to Zoom's token endpoint, `https://zoom.us/oauth/token`.

```javascript
qs.stringify({
  grant_type: 'authorization_code',
  code: code,
  redirect_uri: process.env.ZOOM_REDIRECT_URL,
  code_verifier: code_verifier // Prove possession of original verifier
})
```